**Katana Cloud Inventory in Claude: An Introduction**

Katana Cloud Inventory is inventory management software for product businesses. It has a listing in the plugins section of the Claude marketplace, under the tagline "Run inventory, orders and production in Katana from Claude." The listing says that bringing Katana into Claude lets a business run stock, orders and production on live data, without switching apps.

Two of the listed features deal with getting information into Katana. The first concerns setup. According to the listing, products, variants and BOMs can be built from material that a business may already have: its website, a supplier price list or engineering drawings. A BOM, or bill of materials, is the list of components that go into making a product, and a variant is one version of a product. The listing presents this feature under the heading "Set up fast."

The second feature concerns the documents that arrive during daily work. Under the heading "Turn paperwork into orders," the listing says that photos of production sheets, order emails and supplier quotes become manufacturing, sales and purchase orders. Setup therefore produces catalog records, while paperwork produces orders.

Both features operate within limits that the listing states. It describes the integration as permission-aware, meaning that each user only sees and changes what their Katana permissions allow. It also states that records can't be deleted. A person creating products or orders through Claude is bound by the Katana permissions that person holds.